**Q: I've heard Zoom's hosted MCP can be split up by product, so a Whiteboard request might go somewhere different from a Meetings one. True?**

True. According to the "APIs vs MCP Routing" guide in the partner-built Zoom plugin for Claude, found in Anthropic's `knowledge-work-plugins` repository, Zoom-hosted MCP follows a product-scoped server model, and access to it is OAuth-scoped and governed.

The guide says MCP server surfaces can be scoped to individual products, and it gives Meetings, Team Chat and Whiteboard as examples. Its routing advice comes with a condition: route by product when those surfaces are available. Where a Whiteboard surface and a Meetings surface both exist, each request should go to the one matching its product.